Navigating a contract and pulling out its text is handled by five tools in one Claude marketplace plugin. For orientation there are `get_document_table_of_contents`, `get_containing_section` and `get_items_in_this_section`. For retrieving wording there are `fetch_text_by_item_name` and `get_text_of_this_item`. These five belong to the Definely plugin, whose listing describes its MCP server as giving AI assistants live, deterministic access to contract structure.